**`anthropic_skill`: publishing a folder as a skill**

`anthropic_skill`, a resource of the Anthropic Terraform provider, turns a folder of files into a skill. You describe the files in `file` blocks, and every `path` must begin with the same top-level folder. `SKILL.md` goes directly in that folder, and the folder's name must equal the `name` in the `SKILL.md` frontmatter. Below, that `name` has to be `invoice-checker`.

```hcl
resource "anthropic_skill" "invoices" {
  # other arguments

  file {
    path   = "invoice-checker/SKILL.md"
    source = "skills/invoice-checker/SKILL.md"
  }

  file {
    path   = "invoice-checker/rules.md"
    source = "skills/invoice-checker/rules.md"
  }
}
```